Five rounds of prompt edits lifted the score of a moving company's inventory estimator, which runs on Claude, and the team celebrated. Then someone read the test cases and found that several expected values were wrong. The script had never thrown an error.

The `/claude-api hillclimb` flow, the loop of running a fixed eval and changing the app, separates a runnable eval from a trustworthy one. A harness can execute cleanly and still report misleading numbers. Climbing on a broken measurement is worse than not climbing, because the team improves an artifact, declares victory and ships nothing.

For that reason the flow rules out a lying harness before a round is spent. Step 0.5 includes reading the model's output, the judge's reasoning and the expected value for a handful of the lowest-scoring baseline cases.